Amara asked Claude to start a ten-minute test suite in the background shortly before her company's machine was due to wind down. Claude's reply ended, the tests kept running, and she assumed the worker would stay until they completed.

It waits only briefly. In Claude Code self-hosted environments (public beta on Team and Enterprise plans, off by default), a runner is the process that executes sessions, and `--retire-at` sets the time at which it releases them. When a finished turn leaves background tasks running, the retiring runner waits up to 60 seconds, then releases the session even if they are still going.

If the tasks have finished but the follow-up turn that reads their results has not run, the runner keeps the session until that turn finishes. It waits no longer than `SELF_HOSTED_RUNNER_BG_RESULT_GRACE_MS` for that turn to start.